The `speed` parameter is how a Claude API request uses fast mode, which Anthropic launched on February 7, 2026 for Claude Opus 4.6. Fast mode delivers significantly faster output token generation, up to 2.5x as fast, and it is billed at premium pricing. The launch was a research preview, and access at launch was granted through a waitlist.